If the primary thread's agent in a Claude Managed Agents (beta) session starts no new turn after you stop a child thread it was waiting on, the cause is a missing report. Children report to that agent at the end of a turn, but one stopped by `user.interrupt` does not. Another thread's report can get the agent moving again, and so can a `user.message` that you send.